# What a Claude Code background session keeps when its process restarts

A background session in Claude Code is a full conversation that runs with no terminal attached. You manage these sessions from agent view (`claude agents`), which is in research preview. A process called the supervisor hosts them, and it can stop a session's process and start it again later. Most of what you set on the session outlives that restart.

**Launch choices.** The permission mode, model and effort you chose for the session persist, and so do the configuration flags it carries. Changes made during the conversation count as well: if you switch models with `/model` or adjust effort with `/effort`, the restarted process keeps the new value.

**Effort that came from settings.** Effort behaves differently when you never set it with `--effort` or `/effort` and the session took it from your settings instead. The saved effort is either the `effortLevel` key or a `modelSettings` entry. Claude Code reads your settings again every time it starts a process for such a session, so an edit to the saved effort in `settings.json` reaches sessions you background with `←` or `/bg`, and their later restarts.

**The session's name.** A name you gave with `/rename` or `Ctrl+R` is preserved, which means this command still finds the session afterward:

```bash
claude --resume <name>
```

**A stashed prompt.** While attached to a session, you can press `Ctrl+S` to stash the prompt you were typing. The stash stays with the session when its process is stopped or restarted. Reopen the session and press `Ctrl+S` to bring the text back. The exception is pasted content: anything pasted into the stashed prompt doesn't survive the restart.